**When Cowork members can no longer let Claude skip approval**

Members lose the option of letting Claude act in Cowork without asking for approval when an organization-wide setting is turned off, and turning it on makes the option available to them. The setting is Cowork's "Act without asking" mode. Both directions of the change appear in the Claude API's compliance activities, as `org_cowork_act_without_asking_mode_disabled` and `org_cowork_act_without_asking_mode_enabled`. To list the times it was switched off:

```
GET /v1/compliance/activities?activity_types[]=org_cowork_act_without_asking_mode_disabled
```